# Developer FAQ: Code sessions over SSH and in WSL after the 2026-12-15 Claude Desktop release

These answers describe Claude Desktop v19.28495.1.

**Why did my sandboxed command lose access to my SSH or cloud login?**
The release blocked that access wherever Claude Code's own settings enable the sandbox. Open `~/.claude/settings.json` on the machine where the session runs, and add every folder you need to `sandbox.filesystem.allowRead`.

**A policy blocks my `allowRead`. What next?**
Ask an administrator, who can set `sandbox.credentials.preset` to `"none"` in Claude Code's managed settings. Only when that is the first managed setting do they also set `parentSettingsBehavior` to `"merge"`, which keeps Desktop's policy. Windows environments where people use WSL sessions additionally need `disableWslSessions` set to `false` in machine policy.

**Can I save a `.ps1` file from the host?**
In a third-party (3P) deployment with `remoteFileDownloads` set to `all`, yes. The release extended that value to scripts such as `.js`, `.ps1`, and `.bat` from SSH hosts and WSL. An `.exe`, like other programs and installers, is refused as before.

**Could deleting an SSH session cost me work?**
It could on 3P installs without the Admin Console. After you confirm, the host's `WorktreeRemove` hook runs on the folders created by its `WorktreeCreate` hook, and it can delete uncommitted work and the files of a disk mounted there. Administrators were told to check the hook ahead of the update.

**Why is endpoint security reporting `/proc/self/mem`?**
On those same installs, Claude Code on Linux SSH hosts and in WSL started making one write to its own process memory at launch. The write should be allowed for Claude Code.